**Is ClickUp available for Claude, and how is it described?**

Yes. ClickUp has its own listing in the Claude marketplace on claude.com, at https://claude.com/marketplace/plugins/clickup. The listing carries the tagline "Project management & collaboration for teams & agents," so it presents ClickUp as serving both human teams and AI agents. An "Add to Claude" option appears on the listing and opens in a new tab. Below that, the listing describes a ClickUp connector that links AI agents like Claude with your ClickUp workspace, and it names the tools that the connector provides, such as `clickup_search` and `clickup_create_task`.